# How to package a plugin for upload with the Plugins API

These steps prepare files for `POST /v1/organizations/plugins` (a new plugin) or `POST /v1/organizations/plugins/{plugin_id}/versions` (a new version). The Plugins API serves Claude Enterprise organizations only, and these calls accept an Enterprise Admin API key with `write:plugins`.

**1. Write the manifest.** Include exactly one, at `.claude-plugin/plugin.json`, and declare a `name`. The name takes up to 64 characters of lowercase letters from any alphabet, digits and hyphens; uppercase letters, spaces, underscores and other punctuation are rejected. Hold `displayName` to 64 characters and `description` to 500.

```json
{
  "name": "release-notes",
  "displayName": "Release Notes",
  "description": "Drafts release notes."
}
```

**2. Check skills, commands and agents.** Each `SKILL.md` in `skills/`, or in a path the manifest lists under `skills`, needs valid YAML frontmatter with `name` and `description`. Neither value may include XML tags such as `<example>`. Names must be unique among skills, among commands and among agents. A subfolder of `commands/` or `agents/` becomes part of the command's or agent's name, except for a file or subfolder that the manifest names directly.

**3. Clean up paths.** Move executables out of any top-level `bin/` directory. Use relative paths without `..`, built from letters, digits, spaces and `_ . - / ( ) ,`. Rename files whose paths differ only in letter case, Unicode normalization, or trailing dots and spaces, like `Read.md` and `read.md`.

**4. Choose the upload form.** Send individual files or a single ZIP archive whose name ends in `.zip` or `.plugin`. One top-level folder may wrap the archive's contents. Use DEFLATE or STORE compression, with no encryption and no symbolic links. Remove any file inside that ends in `.zip`; packaged MCP servers (`.mcpb`, `.dxt`) may stay.